Leave out the PKCE challenge in Claude Platform OAuth and the result is `invalid_request`, because all authorization requests need one, using `S256`. Look at the query parameters of any redirect that returns to your app and `iss` is among them. Two standards account for this: RFC 7636 (PKCE) for the request, and RFC 9207 (authorization server issuer identification) for the redirect. The service is in beta, so parameters can change.